Dana runs marketing for a small company that makes hiking backpacks. She wants to know which features hikers are asking for, how a community feels about a recent launch, and which threads are worth sharing with her designers. She wonders whether a Reddit add-on for Claude Desktop is meant for this kind of work.

The Claude marketplace listing for Reddit MCP Buddy names five uses under "Perfect for": market research and trend analysis, community sentiment monitoring, content discovery and curation, user behavior analysis, and real-time discussion tracking.

Dana's goals fall under the first three. Finding requested features is market research and trend analysis, gauging reaction to the launch is community sentiment monitoring, and collecting threads is content discovery and curation. The listing's other two recommended uses, user behavior analysis and real-time discussion tracking, are there if her work expands.